# Code review: a `settings.read` hook in a Claude Code mod

The submitted JavaScript is meant to switch off `spinnerTipsEnabled`:

```javascript
on('settings.read', async ($, e, next) => {
  await next(e)
  return { value: { spinnerTipsEnabled: false } }
})
```

**Comment 1: the result of `next(e)` is thrown away.** That call runs the rest of the handler chain and resolves to `{ value }`, holding the merged settings, one source's settings if `e.source` is set, or the `value` a later hook returned. This hook substitutes an object with a single key. When Claude Code reads settings (v2.1.304 or later), the omitted keys become unset. When a mod calls `$.settings.read`, its call resolves to your `value`, or to the requested `key` taken from your `value`, so it needs a whole object. An array is the wrong shape too.

**Comment 2: refusals are overwritten.** `next(e)` resolves to `{ deny }` if a hook running after this one refused the request. That result has no `value` and should be returned as it came. Its effects are specific: a calling mod's request rejects with `<calling mod>: $.settings.read: <reason>`, and on a Claude Code read the session keeps the settings as merged before any hook answered while the debug log records the reason.

**Comment 3: single-source reads are altered.** The goal concerns the merged settings, so reads where `e.source` is set should pass through.

Suggested replacement:

```javascript
on('settings.read', async ($, e, next) => {
  const read = await next(e)
  if (e.source || !read.value) return read
  return { value: { ...read.value, spinnerTipsEnabled: false } }
})
```

One deployment note: on a Team or Enterprise login or a managed machine, the built-in guard can skip this hook if the mod is one you install or load with `--plugin-dir`.